# Troubleshooting: "Compacted using a summary written while you were away"

**Where it appears:** Claude Code in the VS Code extension's chat panel or the desktop app.

**Symptom.** After a break, the conversation shows this notice:

```text
Compacted using a summary written while you were away · turn off with "idleCompaction": false in settings.json
```

**Cause.** This is idle compaction, the feature that compacts a long conversation you have stepped away from. Claude Code replaced the earlier part of the conversation with a summary, and Claude now works from that summary. Nothing has failed, and you can keep going without taking any action.

**Fix, if you don't want it.** Set `idleCompaction` to `false` in `~/.claude/settings.json`:

```json
{
  "idleCompaction": false
}
```

Edit the file on the machine or WSL distribution where the session runs. Another Claude Code settings file also works. The key needs Claude Code v2.1.290 or later; earlier versions ignore it, and turning off `autoCompactEnabled` is the way to stop idle compaction there.

**A second key that stops it.** Precompute compaction is a related feature: Claude Code summarizes a conversation in the background before the context fills up, which shortens the wait when automatic compaction runs. Every one of those background summaries counts toward your usage. Setting `"precomputeCompactionEnabled": false` makes Claude Code write the summary only at the moment the conversation compacts, and in the VS Code chat panel and the desktop app the same value switches idle compaction off too.

If the notice stopped appearing and you never touched `idleCompaction`, check whether a settings file has `precomputeCompactionEnabled` set to `false`.